**Q: I've been sticking to lower effort for `/code-review` in Claude Code because only those levels ran in the background. Does that still hold if I want a max-effort review?**

No, that difference is gone. Claude Code 2.1.232 (August 13, 2026) made `/code-review` run in a background agent at high, xhigh and max effort, just as it did at the other effort levels. Background execution is therefore no longer a reason to choose a lower level. Pick whichever effort suits the review, max included, and it runs in a background agent. Run `claude --version` if you want to confirm that your installation is 2.1.232 or later.